Before asking a Claude model for faster output, a developer checks both the platform and the model. The platform can be Microsoft Foundry, the Claude API, or Claude Models on Google Cloud in its Google managed or Anthropic managed form. The model decides the feature's status and whether a Messages API request has to carry a beta header, which some models require. For fast mode, that header value is `fast-mode-2026-02-01`.